When a request to remove a service account from a workspace comes back with HTTP 403, look at `error.details.error_code` in the response body. A value of `sandbox_egress_restricted` is paired with that 403 status. It is the named error code of the Claude API's Remove Workspace From Service Account endpoint, `DELETE /v1/organizations/service_accounts/{service_account_id}/workspaces/{workspace_id}`. It is not the only possible failure, because the general HTTP errors shared by all methods can occur here too.